**Find-and-replace was not enough**

Updating a climbing gym's class-booking assistant, a developer moved the list of permitted tool names to its new location and renamed the key, leaving the square brackets in place. A teammate points out that the data type is different now.

The assistant uses the MCP connector, a beta Messages API feature for calling tools on remote Model Context Protocol servers. In the deprecated `mcp-client-2025-04-04` format, `tool_configuration.allowed_tools` was an array:

```json
"allowed_tools": ["tool1", "tool2"]
```

With `mcp-client-2025-11-20`, the allowlist sits in an MCPToolset in the `tools` array. Its `configs` field is an object with one key per tool name:

```json
{
  "type": "mcp_toolset",
  "mcp_server_name": "example-mcp",
  "default_config": {"enabled": false},
  "configs": {
    "tool1": {"enabled": true},
    "tool2": {"enabled": true}
  }
}
```

The allowlist pattern has two parts: each permitted tool set to `{"enabled": true}`, and `default_config.enabled: false` for the rest.